Hitting the per-case wall-clock ceiling, the hard limit on total time for one test case, ends that case as a failure in a Claude eval runner. The runner logs the outcome as a timeout. It does not enter a score of zero, since a zero would look the same as a case where the model genuinely answered badly.